**The JSON output of `--app-info`**

With `--app-info`, the MCP Inspector CLI describes an MCP App (a tool carrying a UI widget) in JSON, shown here expanded:

```json
{
  "hasApp": true,
  "toolName": "get_pros",
  "resourceUri": "ui://pros/view.html",
  "csp": { "connectDomains": ["https://api.example.com"] },
  "permissions": { "clipboardWrite": {} },
  "prefersBorder": true,
  "resourceMimeType": "text/html;profile=mcp-app"
}
```

The `csp` and `permissions` values, plus `domain` when the resource declares one, are not stored on the tool. They live on the UI resource, and for that reason `--app-info` reads the resource.